**HTTP 529 and its streaming equivalent in the Claude API**

Status code 529 is what a non-streaming Claude API request would normally return for a condition that a streaming request reports as an event inside the stream. A developer who knows the 529 status from non-streaming calls needs the event's name to recognize the matching case while streaming. According to a reference answer in Anthropic's Claude Cookbook RAG (retrieval augmented generation) guide dated July 2, 2024, that event is `overloaded_error`.